For every vulnerability scan to begin from an identical clean state, a team can snapshot its sandbox after setup and load that snapshot at the start of each run. The network is open only beforehand, while dependencies are pulled, the build runs, tools are installed, the target is deployed and the existing tests confirm that things work. After the snapshot, network access is removed, and the only traffic permitted during scans goes through a local proxy to the model API. Anthropic lays out this sequence in "Using LLMs to secure source code," dated May 27, 2026.